**Reference sheet: tools and abilities of the Zoho Solo MCP connector**

*What it is.* The Zoho Solo MCP connector, also called the Zoho Solo MCP Server, is listed in the Claude marketplace under the name Zoho Solo. MCP is short for Model Context Protocol.

*Tools.* The marketplace listing shows four tools for the connector. Their exact names are:

```
ZohoMCP_executeTool
ZohoMCP_getFeatures
ZohoMCP_getSchema
ZohoMCP_listTools
```

Every name begins with the prefix `ZohoMCP_`. Two of the four continue with `get` (`ZohoMCP_getFeatures` and `ZohoMCP_getSchema`), one continues with `list` (`ZohoMCP_listTools`), and one with `execute` (`ZohoMCP_executeTool`). The listing gives these names alone, without descriptions or parameters.

*Data covered.* The listing says that the connector can work with contacts, tasks, events, expenses, invoices, payments, and other business data. None of the four tool names mentions one of those data types: no listed tool has "invoice," "contact," or "expense" in its name, even though the connector's description includes all three kinds of data.

*Actions on records.* Creating, updating, and managing business records and activities are all within the connector's stated abilities. The listing ties these actions to a condition, which is that the connector has the required permissions.

*Summary of counts.* The Zoho Solo listing names four tools, six specific kinds of business data plus an open "other" category, and three actions on records: create, update, and manage.